**Real `CLAUDE.md` files in anthropics/claude-code-playground**

The GitHub repository anthropics/claude-code-playground has a `claude-code/` area that documents how people on the team actually configure Claude Code. One kind of setup it covers is the `CLAUDE.md` file, a file of instructions for a project. These files have a directory of their own, `claude-code/claude-md/`.

The directory collects real `CLAUDE.md` files that team members use. Its layout is one folder per file, so each folder corresponds to a single `CLAUDE.md`.

No file appears on its own. Each is accompanied by commentary, which addresses three matters:

1. What the project is.
2. Which instructions earn their place.
3. Which instructions were removed, and why.

The third item means that an entry records more than the present state of a file. A reader sees the instructions that remain and also learns about those that were taken out, along with the reasons for removing them.

All entries share a common format, because each one follows the template at `_template/README.md` in the same repository.

The README for the wider `claude-code/` area attaches a caution to everything it holds, and that includes these files: "These are personal setups shared as-is, not recommendations." A `CLAUDE.md` in this directory therefore shows what someone on the team uses, and it is not put forward as a recommended configuration.